**Before I request budget for fast mode on the Claude API, what should I compare it against?**

Against producing fewer output tokens. A task's time is roughly:

> task time = calls × time to first token + output tokens ÷ output speed + everything else

Fast mode costs extra and works on the middle term. Cutting output tokens, thinking included, shrinks that same term and adds no cost.

Apply this to any paid latency lever: put its cost beside its gain, then look for no-added-cost changes that move the same term, so the paid option isn't your only candidate. Two cautions apply. "No added cost" refers to dollars, and shorter output can still change answers, so run your eval. Also, which levers are available differs by platform.